Credit burndown and Credit top-ups are two CSV files in the Download menu of the Claude for Government Analytics page, offered only to people who can see the credit panel. They have their own date ranges. Credit burndown lists the account's daily spend for the last 30 days, or for 90 days when the 90 days window is selected. Credit top-ups lists the credits added to the account.